**`--setting-sources` and skill sync**

`--setting-sources` is a Claude Code launch option that takes a list of setting sources, and a list that omits `user` stops a terminal session from syncing skills from claude.ai. Managed settings that lock skills to plugin sources block the sync as well. Both restrictions hold with or without the `CLAUDE_CODE_SYNC_SKILLS` environment variable, so setting it to `1` doesn't bring the claude.ai account's skills into such a session.